One model list per platform is enough when checking adaptive thinking support on Claude Platform on AWS, the Claude API, or Claude Models on Google Cloud (Anthropic managed). Any model that can size its own reasoning per request in the Messages API on one of these platforms is also listed for the second API offered there. That second API, where adaptive thinking is always on, is Managed Agents.